**ZDR status of ordinary Claude Messages API calls**

*Quick one: I see "ZDR eligible" listed on Claude features. Does it apply to plain Messages API calls, with any model?*

Standard Messages API calls, the ones that generate Claude responses, are eligible for ZDR (zero data retention). The eligibility comes with a condition: restrictions apply to the models that Anthropic designates as Covered Models. Don't read "eligible" as unconditional for every model. Find out whether the model you call is a Covered Model, and if it is, check the restrictions for that group. The statement is about standard response-generating calls to the Messages API.